**Resetting microphone permission for a different macOS terminal**

If you run Claude Code in a macOS terminal that is neither iTerm2 nor the built-in Terminal, resetting its microphone permission for voice dictation starts with finding the terminal's bundle identifier. The reset command, `tccutil reset Microphone <bundle-id>`, uses that identifier to limit the reset to your terminal. macOS can supply the value through `osascript`. Substitute your terminal's name for `AppName` in this command, then pass the identifier it gives you to `tccutil`:

```
osascript -e 'id of app "AppName"'
```